**My test suite creates throwaway vaults and secrets in Claude Managed Agents. Teardown should delete them. Do I hit `/archive` for that?**

No, `/archive` runs the archive operation, and deleting is a separate one. It uses the `DELETE` method on the resource's own path, with no suffix:

```
DELETE /v1/vaults/{vault_id}                               DeleteVault
DELETE /v1/vaults/{vault_id}/credentials/{credential_id}   DeleteCredential
```

DeleteVault targets the vault, which is the container, and DeleteCredential targets one secret stored in it. Archiving, by contrast, is a `POST` to the same path plus `/archive`. If the teardown code uses the Python or TypeScript SDK, the methods are `client.beta.vaults.delete` and `client.beta.vaults.credentials.delete`, and the SDK sets the Managed Agents beta header, `managed-agents-2026-04-01`, automatically.